**So what is actually progressing when a freshly linked cloud account says "In progress"? Is there a button I missed?**

You haven't missed anything. Once a cloud account is linked in Anthropic's Verification Portal, Anthropic shares your organization's existing user profiles with it, and **In progress** is the status while that sharing runs. The link is already in place, and the only thing to do is wait.

Should the sharing stall, the status on the **Linked accounts** page reads **Taking longer than expected**. The account is linked in that state too; only the sharing of user profiles is stuck. If that status stays, contact your account team or Anthropic support.